**`workflow_run.*` events and run thread lifecycle on the primary stream**

`workflow_run.*` events arrive on the primary stream of a Claude Managed Agents (beta) session, `/v1/sessions/{session_id}/events/stream`. Alongside them, every thread of the run sends `session.thread_created` with the run's `workflow_run_id`, plus `session.thread_status_running`, `session.thread_status_idle` and `session.thread_status_terminated`. When a run thread makes a tool call that needs your client, the server cross-posts it to this stream, just as it does for any child thread.